**Giving every scheduled run its own spending limit**

A nightly agent on Claude Managed Agents (beta) gets its sessions from a deployment, and each of those sessions should have a spending limit. What you want is a single figure, priced at public list prices, that is attached to Monday's session, then to Tuesday's, and to every later one individually. A deployment budget provides that. It applies the session-level cap to each session the deployment starts, so read the figure as a per-session amount.